Priya runs operations for a small engineering firm whose team wiki lives in Confluence. Before her workspace connects the @claude agent to it, she wants to know how much of the wiki's API has been written down for the agent, and where.

Anthropic's claude-tag-plugins repository on GitHub holds plugins that connect @claude to common SaaS services, one plugin per service. Its confluence plugin includes a skill named confluence-api, and that skill carries an endpoint reference for the Confluence Cloud REST API at this path:

```
confluence/skills/confluence-api/references/api.md
```

The file covers pages, body formats, spaces, blog posts, comments, attachments, labels, versions and content properties. It also has parts on CQL search, content conversion, storage format macros, users and groups, and space permissions. Priya can read that one file to check whether the operations her team needs are documented.